**The organizational checklist for multiplayer AI**

The organizational checklist in Claude Academy's course "Building Effective Human-Agent Teams" gives a team five readiness checks to run before AI agents join its work:

1. What people and agents need is open and searchable.
2. Who owns what is written down, agents included.
3. Every teammate has the right tools for the job, agents too.
4. An agent's key work can be checked before a person sees it.
5. A written north star, the team's clear goal, exists and everyone can point to it.